Last week's odd answer from Claude is easier to examine when both the request text and the reply text were saved. For Claude called through Amazon Bedrock, that record of prompts and completions can be kept by a Bedrock service that you turn on. Neither AWS nor Anthropic gains any access to your content as a result of enabling it. The Bedrock feature to look for is the invocation logging service.